**Q: Creating a credential on a Claude Tag Bundle timed out. I believe it's OK to just resend it. Same for domain rules?**

Yes to both. In the Claude Tag beta API, these two requests can be sent again after a timeout or a 5xx error:

```
POST /v1/organizations/claude_tag/bundles/{bundle_id}/credentials
POST /v1/organizations/claude_tag/bundles/{bundle_id}/domains
```

The first is Create Bundle Credential. The second is Create Bundle Domain, which stores a Bundle Domain, an entry that allows or blocks requests in sessions that can use the Bundle. The repeated request returns 409 if the credential or Bundle Domain was already stored.

Create Bundle behaves differently: resending it creates a second Bundle, so wait briefly and list the Bundles first.